The Founder's Playbook, Anthropic's guide to building an AI-native startup, describes how AI changes the Launch and Scale stages. Launch readiness, it says, compresses from a pre-launch scramble into a continuous workstream. At scale, the operational weight that used to force early hires into firefighting roles can increasingly be handed off to AI. According to the guide, that frees the team to spend its attention on the judgment calls that become the startup's moat.